**Review comments on a team wiki draft about a self-hosted Agent Proxy**

The draft describes what Anthropic records when Claude Tag (Claude in Slack) sends outbound requests through a self-hosted Agent Proxy. Four sentences need correction.

> "The **Network events** export on the **Activity** page lists every request."

Overstated. Anthropic keeps these entries on a best-effort basis, for Claude Tag sessions and the sessions and routines they start, whether requests go through Agent Proxy or a self-hosted one. Organizations with some compliance settings get none.

> "Proxy logging covers Slack work only and expires with our retention period."

Both halves are wrong. Service logs of the proxy's calls cover claude.ai/code sessions too and don't follow the data retention period. They hold details such as time, status, user agent, the connecting network address, in some cases the destination, and organization, environment, session and account IDs. Anthropic can copy them to its analytics systems.

> "Revoking an Agent Proxy key erases it."

Anthropic doesn't keep the key itself, but it keeps each key's label, creator and dates until the organization is deleted, and a record of each revoked key or token with no set expiry. Details of saved credentials, such as allowed hosts, type, creator and last use, are copied to analytics systems without the secret.

> "Repository names are only ever hashed."

Fetch and push records through Anthropic-managed git can include a hash of the repository name, but pull request records include the repository and branch names. These three record types don't follow the retention period. Anthropic can also keep records with identifiers for credential sign-in failures and for tokens issued for model calls. The key, credential and git records also apply to claude.ai/code sessions.